**Q: Newbie question: where are the settings in the Zoom Windows Meeting SDK? Audio, video, wallpaper, that kind of thing.**

A: They live under `ISettingService`, one of the Level 1 services reached from the global factory functions in `zoom_sdk.h`. According to the Zoom plugin's singleton hierarchy guide in Anthropic's knowledge-work-plugins repository, `ISettingService` exposes seven setting contexts at Level 2: `IGeneralSettingContext`, `IAudioSettingContext`, `IVideoSettingContext`, `IRecordingSettingContext`, `IShareSettingContext`, `IStatisticSettingContext` and `IWallpaperSettingContext`. All seven are leaves, meaning that there are no further helpers below them. This branch is separate from `IMeetingService`, which holds meeting controllers such as `IMeetingAudioController` and `IMeetingVideoController`.